The Worksheet tasks row of the social studies Tier Design table is written last, according to Anthropic's `k12-lesson-differentiation` skill, with at most 40 words per cell. Claude is told to read that tier's final worksheet top to bottom and name every printed task in order: tasks with their printed scaffolds, tier-only add-ons by printed heading, the exit ticket, the "If you finish early" anchor task and the Reflect prompt. Items are listed without restating their text. Nothing unprinted may be named, including "on request" supports or dropped organizers, and no cell may copy another tier's cell.